**Our admin controls plugins and hasn't enabled the Product Management one in Claude Cowork. Does that block me from doing the metrics narrative?**

It doesn't block you. When an admin manages plugins and the Product Management plugin isn't available yet, you can skip that setup step, because the metrics narrative prompt works in Claude Cowork without it. The plugin is a head start: it helps you write feature specs, plan roadmaps, and synthesize user research faster, and it also helps keep stakeholders updated and stay ahead of the competitive landscape. For metrics work specifically, it ships with `/metrics-review` and other analysis skills. Until it is available, paste the prompt that asks Claude to find the anomaly, segment to the driver, and write the narrative.